"We capped every reply at 6 MiB, so the agent gets the whole file." That line sits in a design review for a contract-comparison product at a construction company. The agent runs on self-hosted Claude Managed Agents and pulls subcontractor agreements through a Model Context Protocol (MCP) server, which exposes the document store as tools.

The cap solves one problem but not the other. Keeping under 8 MiB avoids refusal, since the self-hosted server turns away only larger MCP responses and gives the model an error for them. It doesn't promise complete reading. Long results are shortened, which means the model might see just a portion of a 6 MiB agreement bundle even though the call succeeded.

The reviewer asks for a different tool design: return one agreement, or one group of clauses, per call, so that the comparison doesn't depend on a single very long result.